**Sign-off checklist for a finished sandbox migration**

Reviewers can use this list before approving the removal of Claude API calls from `limited` cloud sandboxes in Claude Managed Agents (beta, header `managed-agents-2026-04-01`). Schedule the review ahead of December 14, 2026. Before that date the Claude API accepts many of the calls it restricts from these sandboxes, so "the tests pass" isn't evidence of completion.

1. **Was the search wide enough?** It should cover the files, repositories, agent prompts and deployments that sessions use, plus vault credentials, which are checked for API keys from any Claude organization.
2. **Did it include every credential type?** Access tokens and other Claude credentials can fail on the restricted calls as API keys can. For files on disk, one command covers all the strings:

```bash
grep -rnE 'ANTHROPIC_API_KEY|sk-ant-|claude_code/routines|ANTHROPIC_AUTH_TOKEN|ANTHROPIC_PROFILE|fdrl_|ANTHROPIC_ENVIRONMENT_KEY|ANTHROPIC_WORK_SECRET' .
```

   The first three strings find API keys and Claude Code routine tokens, the next three find access tokens, and the last two find self-hosted worker credentials.
3. **Was each key traced?** Every key should map to the sandbox code that calls the Claude API with it.
4. **Where are vault credentials saved now?** The right answer is a developer machine, CI or your servers. Reject any sandbox code that archives or deletes a vault or vault credential to replace it: a successful call makes the old credential unusable for good, even when saving the replacement fails.
5. **Are other organizations' API keys gone?** They must be deleted from every searched location.
6. **Was the same search rerun?** Approve only if it shows no remaining API key from another organization and no sandbox code making a call from the move list.